Web search as a whole is stable on five platforms, yet one model has a narrower list that is worth checking before deployment. For that model, search with cited sources is supported on Microsoft Foundry, on Claude Models on Google Cloud (Google managed) and on the Claude API. Claude Platform on AWS and the Anthropic managed Google Cloud offering do not appear on its list. The model is Claude Mythos Preview, requested as `claude-mythos-preview`.